**When the registered redirect URI uses localhost**

If your identity provider's registered redirect URI reads `http://localhost:<port>/callback`, Claude Desktop on 3P has to use the matching host during Workforce Identity sign-in to Google Cloud's Agent Platform (formerly Vertex AI). That situation is the only reason to select `localhost`; the other permitted value is `127.0.0.1`. The setting that holds this choice is `redirectHost`, a child attribute of the `inferenceVertexWorkforceOidc` object.